Priya, a freelance developer building a transcription tool for a podcast studio, has three Zoom documentation tabs open and cannot tell whether she needs one set of credentials or three. Each page seems to call them something different.

The Scribe skill in the partner-built Zoom plugin for Claude, in the anthropics/knowledge-work-plugins repository, records this inconsistency in the current Zoom docs. Scribe is Zoom's file/storage transcription service under `AI Services`. The skill lists three namings:

- The AI Services auth page uses `API key` / `API secret`.
- The Build-platform credentials page uses `SDK key` / `SDK secret`.
- The quickstart code uses `ZOOM_API_KEY` / `ZOOM_API_SECRET`.

Priya's confusion therefore has a known cause. The skill describes these differences as naming drift across Zoom's portal and documentation.